A request to Claude Fable 5 is checked by safety classifiers when it arrives, and the checking continues while the response is being generated. A decline can therefore come before any output exists or after generation has started. In the Messages API, the signal that a classifier has declined the request is the response's `stop_reason` field, which carries the value `"refusal"`.